Members of a gym chain message a class booking assistant all day long. Its fixed instructions on Claude Sonnet 5.6 run to roughly 470 tokens, and each request pays the full input price for them.

The instructions sit just under the 512-token minimum that Claude prompt caching sets for Claude Sonnet 5.6, so the Claude API doesn't store them and reports no error. For a prompt that is reused often and only slightly short, expanding it is worth considering. Cache reads cost much less than uncached input tokens, at a rate that differs by model, so the longer prompt can cost less overall.

The developer could add a few example bookings to pass 512 tokens, then put `cache_control` on the last block that stays identical across members. Afterward, a nonzero `cache_read_input_tokens` in the response's `usage` confirms that requests are reading the cache.